A travel planner shows itineraries that Claude saves through a tool call. Its developer tries to parse every streamed piece on arrival, and the log fills with parse errors because each piece is only part of the JSON.

The Claude Messages API defines an accumulation contract, a three-step rule for rebuilding streamed tool input from events:

1. When `content_block_start` arrives with `type: "tool_use"`, create an empty string: `input_json = ""`.
2. Every time a `content_block_delta` has `type: "input_json_delta"`, add its fragment: `input_json += event.delta.partial_json`.
3. When `content_block_stop` arrives, parse the accumulated string.

Parsing happens once, after the block closes. The same three steps apply whether or not the tool sets `eager_input_streaming`, the field that enables fine-grained tool streaming. With that field set to `true`, the server does not validate the fragments, so step three should be guarded against invalid JSON.